**Our browser driver can't hold a mouse button or a key down. Must we fake those actions to use Claude's browser use tool?**

You can withhold them instead. Mark each one as disabled in `configs`:

```json
{
  "type": "browser_toolset_20260801",
  "configs": {
    "left_mouse_down": { "enabled": false },
    "left_mouse_up": { "enabled": false },
    "hold_key": { "enabled": false }
  }
}
```

Those three members are on by default, and with this setting they vanish from the tool definition that Claude receives. Removal from the definition is no guarantee that a call naming one of them never shows up. Your executor, the code that runs Claude's calls against your browser, should answer any such call with an error result.